Crossword clues at a puzzle publisher should come from the clue-writing agent that the editors tuned, yet the lead agent sometimes makes up a helper of its own on the spot.

Those improvised helpers are inline agents, unsaved agents that Claude Managed Agents (beta) permits by default. Setting `inline_agents` to `{"type": "disabled"}` restricts the lead to listed agents. The setting exists under `subagents` (direct delegation) and under `workflows` (background programs that run many agents), and the developer can disable either or both:

```json
"subagents": {
  "type": "enabled",
  "inline_agents": { "type": "disabled" },
  "predefined_agents": ["agent_01J8XkN5uT3vHpLqRfWdY2"]
}
```

Wherever inline agents are off, `predefined_agents` must hold at least one agent, or the request returns a 400 error. For updates, the server judges the settings as they stand afterward. This fragment sits in a `multiagent` block of type `multiagent_20261001`, unavailable on Amazon Bedrock.